**One comment, repeated five times in a nine-statement policy**

The comment below marks a permission for a call that Anthropic was not making at the time of writing. It sits above `ReadInventoryManifests`, `ListInventoryReports`, `ReadBucketTags`, `ReadIntelligentTieringConfiguration` and `DescribeBucketKey` in the review-only Amazon S3 Terraform file for Enterprise Frontier Safeguards (EFS). The other four statements lack it: `ProbeUnderVerifyPrefix`, `ListVerifyVersions`, `ReadBucketConfiguration` and `EncryptAndDecryptThroughS3`. All nine serve the role for "Test setup" and later checks, in the policy named `anthropic-verify`.

```hcl
# When this file was written, Anthropic did not make this call. It is
# granted so that a later use needs no update.
```